"Ground responses in quotes" describes a two-step prompt for long document tasks on Claude Platform. Step one asks Claude to quote the parts of the documents that are relevant, for instance inside `<quotes>` tags. Step two asks it to carry out the task on the basis of those quotes, for instance inside `<info>` tags. On current Claude models, including Claude 4.6 and later models and Claude Haiku 4.5, the technique helps the model focus on relevant content and ignore the rest of the document.